A tool runner in a Claude SDK is no guarantee of client-side compaction. The C#, Go, Java and PHP SDKs each include one, yet none of them supports `compaction_control`, the option that has the SDK replace conversation history with a summary. The Python SDK's tool runner lacks it too in v1.0 and later. These SDKs use server-side compaction, which works with the tool runner when the request passes the `compact_20260112` edit in its `context_management` parameter.